Ravi, a lab administrator, tried to restrict Claude's shell commands to about four gigabytes on shared WSL machines. He typed `4e9` as the value, and builds still grew unchecked.

The format was the problem. Claude Code's `CLAUDE_CODE_TOOL_MEMORY_LIMIT` variable (Linux and WSL, v2.1.233 or later) caps memory for Bash, PowerShell, and Monitor tool commands, and it accepts either a plain number of bytes or a size ending in `K`, `M`, `G`, or `T`. A value it can't read as a size, `4e9` included, is ignored. Ravi should write this and launch `claude` again:

```bash
export CLAUDE_CODE_TOOL_MEMORY_LIMIT=4G
```

Five values deliberately switch the cap off: `0`, `off`, `false`, `no`, and `none`. On a large machine where no restriction is wanted, he can set any one of them.